**Thread-level `usage` fields**

`list_cost` and `active_seconds` appear on a thread's own `usage` object in Claude Managed Agents (beta) thread retrieval responses, priced for that thread. `list_cost` is consumption at public list rates, and `active_seconds` is running time. The per-thread figures are rounded independently of one another and exclude the session's running-time cost. As a result, they do not sum exactly to the session's `list_cost`. The session-level figure is the one that the session budget, its hard spend ceiling, is enforced against.